**A second deployment that needs no new model string**

A beekeeping-records app turns apiary notes into tidy hive reports by calling Claude Sonnet 5 on the Claude API. A farm cooperative now wants its own copy running through Microsoft Foundry, and the developer has started a per-platform lookup table for the model's name.

For this move the table is unnecessary. The model ID, the string that selects a model in a request, is identical on both:

```
claude-sonnet-5
```

That string selects Claude Sonnet 5 on five platforms: the Claude API, Microsoft Foundry, Claude Platform on AWS, Claude Models on Google Cloud (Google managed), and Claude Models on Google Cloud (Anthropic managed). Only the two Amazon Bedrock platforms use different, prefixed IDs. Claude Sonnet 5 is a legacy model, so the developer should also consider migrating to Claude Sonnet 5.6.